Embed/sign settings in the Xcode target are the first thing to validate when a macOS app has framework or load problems with the Zoom Video SDK. Architecture compatibility and minimum macOS version compatibility need checking as well. The Zoom plugin for Claude, kept under `partner-built/zoom-plugin` in Anthropic's `knowledge-work-plugins` repository, lists these diagnostics under "Framework/load issues" in its Video SDK macOS troubleshooting guide.